An amateur football league's fixture planner calls the Claude API to resolve pitch clashes, and that single feature dominates its spend. The developer is tempted to write "switch to a cheaper model, save 40%" on the roadmap.

A single figure overstates what is known. Lowering effort or changing model is a tradeoff that exchanges cost for intelligence, and the quality cost stays unknown until the project's eval runs. A cheaper model that fails still bills its tokens and then the retry, which is why spend is judged per completed task. The ceiling for this lever is therefore carried as a range. To get it, the developer applies the published tradeoff curves on the Cost Optimization page to the biggest spend concentrations, here clash resolution. If that page cannot be fetched, the ceiling is reported as a relative bucket such as largest, medium or small.